# Should an MCP client call `server/discover` first?

In Model Context Protocol (MCP) version `2026-07-28`, the `server/discover` method is mandatory for servers and optional for clients. Every server must implement it, so a client can count on it being there, but no client is obliged to send it.

The call can be skipped because each request describes itself. Inside `params`, every request has a `_meta` object with `io.modelcontextprotocol/protocolVersion` (such as `"2026-07-28"`) and `io.modelcontextprotocol/clientCapabilities` (such as `{"elicitation": {}}`). Clients should add `io.modelcontextprotocol/clientInfo`, holding a `name` and a `version`, unless configured not to.

**Call it first when** the client wants to know what the server supports before issuing other requests. A single request returns the server's identity, its capabilities and its supported versions. The `supportedVersions` list shows which protocol versions the server accepts.

**Skip it when** the client would rather send its request, such as `tools/list`, directly. The client must then be ready for a version error. A server that does not support the version declared on the request rejects it with an `UnsupportedProtocolVersionError`. That error lists the versions the server does support, and the client retries with one that both sides speak.

**Repeating it before each request is unnecessary.** The discovery response is typically cacheable, so a client can reuse it.

| Situation | Approach |
|---|---|
| Identity, capabilities and versions are needed up front | Send `server/discover` |
| A reusable discovery response is already at hand | Reuse it |
| The client prefers to send its request directly | Send it and handle `UnsupportedProtocolVersionError` |

Whichever path is taken, the protocol version and client capabilities still go in `_meta` on each request.